Midway through a long code review, a developer-tools startup's assistant learns that the repository has entered a release freeze and should get only minimal suggestions. The product uses Microsoft Foundry (hosted on Anthropic), and editing the opening instructions makes every request miss the prompt cache.

Mid-conversation system messages avoid that miss: the freeze notice goes into `messages` as a `role: "system"` entry where it becomes relevant, and everything before it remains cached. Microsoft Foundry (hosted on Anthropic) offers the feature in the Messages API on thirteen models:

- Claude Fable 5.2, Claude Fable 5.1 and Claude Fable 5
- Claude Mythos 5.2, Claude Mythos 5.1 and Claude Mythos 5
- Claude Opus 5.6, Claude Opus 5.5, Claude Opus 5 and Claude Opus 4.8
- Claude Sonnet 5.6 and Claude Sonnet 5.5
- Claude Haiku 5.5

The startup appends the notice right after the latest user turn.